**Q: We'd love for Zoom meetings to look like part of our own Windows desktop app instead of popping up Zoom's standard window. Can the Meeting SDK do that, and who is responsible for what?**

It can, through Custom UI mode. In the Zoom Meeting SDK for Windows, Custom UI mode lets your app create its own meeting window in place of the SDK's default meeting UI. The work is split in two. The SDK renders the video into your window using Direct3D, and your app controls all layout, all window management and all UI elements. That division is how the Zoom plugin for Claude, in the anthropics/knowledge-work-plugins repository, describes the mode on its Custom UI architecture page.